Campfire builds an AI-native ERP (enterprise resource planning software) for finance teams. Its CX, or customer experience, Slack channel with Claude Tag "exploded in popularity," according to the Claude Tag guide for startups. Sales uses the channel to validate functionality during prospect conversations rather than having to "ping 10 different people," which lets them answer in the moment. Nancy Jin, AI engineering manager at Campfire, said, "Claude Tag basically acts as our central knowledge base."